**Q: Headers on a Zoom Team Chat webhook?**

A: Three, on every webhook, according to the Team Chat webhook guide in the Zoom plugin, a partner-built Claude plugin in anthropics/knowledge-work-plugins. `x-zm-signature` carries the signature used for verification and takes the form `v0=...`. `x-zm-request-timestamp` carries a Unix timestamp. `content-type` is `application/json`. The guide's example looks like this:

```javascript
{
  'x-zm-signature': 'v0=abc123...',          // Signature for verification
  'x-zm-request-timestamp': '1234567890',    // Unix timestamp
  'content-type': 'application/json'
}
```

The first two are the ones your server reads when it verifies the request: the timestamp goes into the message that gets signed, and the signature header is what the computed value is compared against.